A freelance web developer opens Claude Code on Monday morning to finish a client's checkout page and is turned away before any work starts. She wants to know why, and whether she can contest it.

Claude Code tells her that the account is on hold, using one of two messages:

```
Your account is on hold and can't use Claude Code. View details or appeal: https://claude.ai/restricted
Your account is on hold and can't sign in to Claude Code. View details or appeal: https://claude.ai/restricted
```

One wording says the account can't use Claude Code, and the other says it can't sign in. Both send her to the same address, https://claude.ai/restricted, where she can read the details of the hold or file an appeal. In the Claude Code error reference, these two account-hold messages count as authentication errors and appear under Authentication.